**To bound what a customer spends in your app, look to the customer's settings**

Lowering a spend limit on your organization or on one of its workspaces won't hold back Claude API requests that a customer pays for. Two customer-side controls will: the monthly spend cap that the customer can set for your app, and their organization's own monthly spend limit. Reaching either gets the request refused. This is the behavior of Linked billing, the beta Claude Platform OAuth feature for charging usage to a customer's Claude organization. The monthly spend cap of your usage tier, unlike limits you set, still applies.